**Claude Code monorepo setup: commands, reads and symbols**

Claude Code needs more careful setup on a very large monorepo, and Anthropic's December 2026 article "The path to an AI-native SDLC" lists several measures. Three of them concern checks and the way Claude reads the code:

- Give each area its own test and lint commands.
- Prevent reads of generated and vendored code.
- Add a code intelligence plugin, so Claude can find symbols without a file scan.